Amara is building a local helper that Claude Code launches to read a settings file from her project. Her relative paths depend on the directory the process starts in, so she has hard-coded a path from her own laptop, which breaks for teammates.

Her helper is a stdio MCP server, a Model Context Protocol server that runs as a local process. Claude Code sets the variable `CLAUDE_PROJECT_DIR` in the environment of the stdio server it spawns. Reading that variable from inside the server process lets the server resolve paths without depending on the working directory.

In Node:

```javascript
const projectDir = process.env.CLAUDE_PROJECT_DIR;
```

In Python:

```python
import os
project_dir = os.environ["CLAUDE_PROJECT_DIR"]
```

Amara can delete the hard-coded path and build on this value. The variable exists in the server's environment, not in Claude Code's own.